**A point past the edge of the screen**

Picture a `scroll` call with `"coordinate": [5000, 400]` reaching an application whose display is far narrower than 5,000 pixels. With the computer use tool in the Claude API (`computer_toolset_20260801`), the answer is an explanation of the problem, returned to Claude as a `tool_result` with `is_error: true`. An action that your code is unable to execute gets the same treatment, and only the message differs.

```json
{
  "type": "tool_result",
  "tool_use_id": "toolu_01Yc5h8UmZ2xNv4qA7bP9fRd",
  "toolset_name": "computer",
  "content": "Error: Coordinate (5000, 400) is outside the display bounds.",
  "is_error": true
}
```